The Claude API's data retention policy applies to Claude Models on Google Cloud (Anthropic managed) as well, together with its model-specific requirements. Anthropic is the data processor for this offering, which it runs and which customers reach through their Google Cloud projects. Some supporting services process data outside Google Cloud. Anthropic's trust and safety systems are one example.